If an earnings preview states A + B + C = X, then X should be confirmed as arithmetically correct before it feeds a later formula. One skill applies that check to all multi-step work, naming segment y/y changes, y/y growth rates, LTM (Last Twelve Months) P/E and quarterly figures implied by annual guidance. Steps are shown one by one, and any doubt is settled by going back to the raw data. The S&P Global plugin's `earnings-preview-single` skill names this the Calculation Integrity Rule.